PCM 16-bit is the required audio format for a virtual microphone, meaning custom audio sent into a meeting through the Zoom Meeting SDK for Windows, according to the Zoom plugin's "Send Raw Data" guide in anthropics/knowledge-work-plugins. The encoding is signed 16-bit little-endian. Five sample rates are listed: 8000, 16000, 32000, 44100 and 48000 Hz. The audio can have one channel (mono) or two channels (stereo).